**Briefing: Canopy's global layout**

Subject: the page frame that the Canopy build plan specifies for its JIRA-like project management app. The plan is `prompts/canopy/BUILD_PLAN.md` in anthropics/riv2025-long-horizon-coding-agent-demo, an Anthropic repository that is archived and no longer maintained.

**Header.** A fixed top navigation bar, 56px high, stays sticky on scroll. Its background is the primary forest green, #1B4332, with white text. On the left are the Canopy logo with its leaf icon and a global search input that takes focus on Cmd+K. The center holds the project selector dropdown and the "+ Create" button, which opens the issue create modal. The right side ends in a user avatar menu. A notifications bell appears there too, but only as a placeholder for a future feature.

**Sidebar.** At full size the sidebar is 240px wide. Cmd+[ or the hamburger icon shrinks it to a 60px strip of icons, animated over 200ms. The icons come from Lucide React at 20x20px. Four headed groups organize it: Planning (Roadmap, Backlog, Active Sprints), Board (the Kanban view), Reports (Burndown Chart, Velocity Chart, Sprint Report) and Project (Project Settings, Components, Labels). The item currently selected gets an accent background of #D4A373 at 20% opacity.

**Content area.** The remaining space belongs to the main content, on a warm off-white background, #FAF9F6. It has 24px of padding, and its content stops growing at 1400px, centered when the screen is larger.